**Q: I ran a company name through `get_info_from_identifiers` and got an error back. If I'm following S&P Global's funding-digest skill correctly, I shouldn't drop the company yet and should try other identifiers first. Have I got that right?**

You have. The funding-digest skill in the S&P Global plugin, found in Anthropic's anthropics/financial-services repository, reads an empty or error response from `get_info_from_identifiers` as meaning that the name doesn't exist in S&P Global. It then gives three alternatives to try. One is the alias listed in the skill's reference file `references/sector-seeds.md`. Another is the company's legal entity name. The third is the `company_id`, passed directly in place of a name.